A backend developer wants a quick look at a teammate's small pull request before lunch, and a deeper examination of a large refactor later in the day. Claude Code 2.1.202 separates the two. It changed `/review` back to a fast single-pass review, while `/code-review` runs the multi-agent review at a chosen effort level:

```
/review <pr>
/code-review <level> <pr#>
```

She uses the first for the small change and the second, with a level she picks, for the refactor.

That afternoon she adds an MCP server, which supplies tools to Claude Code, and gives its config a `url` but no `type`. Before 2.1.202 this produced the misleading error "command: expected string". Version 2.1.202 replaced it with a clearer error that suggests adding this:

```json
"type": "http"
```